**Comparison: three planning skills in the Search Console Skills plugin from Automations.app**

Automations.app publishes a plugin called Search Console Skills - Automations.app in the Claude marketplace, where it appears in the Marketing and Websites categories. It carries the Verified developer tier, which means Anthropic has verified the identity of the developer. Three of its skills produce planning documents for SEO (search engine optimization) work, and the listing gives each its own output and inputs.

| Skill | What it produces | What it uses |
|---|---|---|
| `sc-content-decay-portfolio` | A refresh, maintain or investigate queue for previously strong content | Longitudinal Search Console evidence and editorial context |
| `sc-content-investment-brief` | An editorial investment queue | Search Console opportunity evidence, business relevance, effort and measurable acceptance criteria |
| `sc-localization-rollout` | A country, language and page-locale opportunity matrix for multilingual SEO investment | Search Console and approved business context |

Two of the three build queues. The decay skill is concerned with content that was strong earlier, and its evidence is longitudinal, meaning that it is tracked over time. The investment brief skill works from opportunity evidence and adds business relevance, effort and acceptance criteria that can be measured.

The localization skill is the one whose output is a matrix. That matrix covers country, language and page locale, and the business context that goes into it is described as approved.

All three draw on Search Console, and each combines it with an editorial or business input.